# Comparison: the prover and the breaker in openshell-policy

The openshell-policy reference in anthropics/claude-quickstarts restrains Claude Managed Agents sessions in OpenShell sandboxes with two different controls. One judges policies, and the other judges a session's conduct.

**The prover judges policies.** It checks a candidate against the base rules plus the *ceiling*, the signed maximum network access for a kind of agent. `within_boundary` is the sole passing result. Everything else fails (`exceeds_boundary`, `unsupported`, `inconclusive`, `invalid_input`, `error`), and the exit code has to match the result. Each policy change is covered:

| Change | Candidate | On failure |
|---|---|---|
| `grow` decides a proposal | the gateway's candidate effective policy | Rejected if it exceeds; left for a person if unproven |
| Promote adds starting grants | base, current grants and each new one alone; then base and all new grants | That grant is skipped; nothing written |
| Shrink removes grants | base and new grants, first against base and old grants, then the ceiling | Nothing written |
| `make check` or CI | base and current grants | Non-zero exit |

**The breaker judges conduct.** It sits inside `grow` and shares its code with `agentpolicy stop`. Two things trigger it: a session that keeps requesting access it is refused (`max_rejections`, counted since the last resume), and a request that the Claude reviewer calls suspicious, rejected or escalated. Drafts that OpenShell produces itself are excluded, since a denied connection is not a request and one fetched page could cause any number.

**Where they meet.** A failed proof in `grow` settles one proposal, while the breaker stops the whole session. Because `grow` looks for a stop before every decision, a stop that arrives partway through a pass takes effect at once.